**Shoppers type freely into our Claude-powered store assistant. How can that be non-promptable when a coding assistant isn't?**

The difference is in what comes back. A promptable offering has open-ended instructions and open-ended output, and limiting either side makes it non-promptable, provided your product enforces the limit. Four offerings show the combinations:

| Offering | What is limited | Classification |
|---|---|---|
| Coding assistant | Nothing: people ask for anything and get the code Claude writes | Promptable |
| Meeting recap | Instructions: you write them, and people get a summary | Non-promptable |
| Shopping assistant | Output: people ask in their own words and get only your listings | Non-promptable |
| Fraud check | Both: people make a purchase and see "approved" or "declined" | Non-promptable |

Your store assistant fits the third row if shoppers receive only your listings.